**Create Bundle Domain with curl: allowing a host in Claude Tag**

Create Bundle Domain (Claude API, beta) stores a network rule for a Claude Tag Bundle. This call allows `example.com`:

```bash
curl https://api.anthropic.com/v1/organizations/claude_tag/bundles/$BUNDLE_ID/domains \
    -H 'Content-Type: application/json' \
    -H 'anthropic-version: 2026-10-21' \
    -H 'anthropic-beta: experimental-claude-tag-2026-10-21' \
    -H "Authorization: Bearer $ANTHROPIC_API_KEY" \
    -d '{
          "action": {"type": "allow"},
          "match": {"hosts": ["example.com"]}
        }'
```

Because neither `methods` nor `ports` is sent, the allow covers only `GET`, `HEAD` and `OPTIONS` on port 443. Allowing a named host also stops other methods that only the environment allowed. In Anthropic-hosted environments, Claude's fetch tool and GitHub API requests and Git operations are not covered.